Request traces from a piano-practice coaching app show one student's session repeating a pattern: a small request gets a 404, the full history follows, and the next small request gets a 404 again.

The app sends turns to Claude Opus 5.6 through the Python SDK helper for message threads, a beta Messages API feature that stores a conversation briefly. A single `thread_not_found` can simply mean that the thread expired, and the helper recovers with a replay, which sends the full conversation again. A second `thread_not_found` on the continue request right after a replay marks a conversation that the API can't store.

What happens next depends on how the helper was created. Without the setting below, it replays the whole conversation on every turn, which is the pattern in the traces. With it, the helper sends that turn and every later one without `thread`:

```python
thread = client.beta.messages.thread(
    model="claude-opus-5-6",
    max_tokens=16000,
    unsupported_request_behavior="continue_unthreaded",
)
```